**Q: I've written plenty of single-script commands. Can one Claude Code plugin command chain several steps and choose files based on the arguments it receives?**

It can. The multi-step workflow pattern in the plugin-dev plugin's command-development reference sets `allowed-tools: Bash(*), Read` and chains a prepare step, a config load and an execute step:

```markdown
---
description: Complete plugin workflow
allowed-tools: Bash(*), Read
---

Step 1 - Prepare: !`bash ${CLAUDE_PLUGIN_ROOT}/scripts/prepare.sh $1`
Step 2 - Config: @${CLAUDE_PLUGIN_ROOT}/config/$1.json
Step 3 - Execute: !`${CLAUDE_PLUGIN_ROOT}/bin/execute $1`

Review results and report status.
```

`${CLAUDE_PLUGIN_ROOT}` is the plugin directory's absolute path. The positional argument `$1` goes to both executables and also selects the config file name. The variable combines with more than one argument as well:

```markdown
Run: !`${CLAUDE_PLUGIN_ROOT}/bin/process.sh $1 $2`
```